Hana, a release engineer, is looking at a compatibility check on a pull request and needs to know which earlier code it compared against.

The CLAUDE.md of anthropic-sdk-typescript explains this for repositories where CI runs `detect-breaking-changes`. The job checks the generated tests from a base against the contributor's branch. The base is the `breaking-change-baseline` tag when the repository has one, and otherwise `main`. With neither a tag nor `main`, the job skips.

A repository that also keeps a separate branch for the next release works differently. There, a branch with commits of its own uses the commit where it left the next-release branch, so a break that is already there doesn't fail it. If one of the branch's own commits carries a `breaking-change-baseline-<name>` tag, that commit is the base. Hana checks the tags and branch layout to identify hers.